**`message.uuid` on Claude Code's assistant response event**

`message.uuid` on a `claude_code.assistant_response` OpenTelemetry event is the UUID of one session transcript entry. Claude Code persists an API response as one transcript entry per content block, so the attribute picks out one of them. For a text reply it is the last entry, which the next turn's `parentUuid` chains from. For an event with `tool_use_id` (Claude Code v2.1.332 or later), it is the entry holding the tool call. The transcript format is internal and changes between versions, so joins on this field are version-specific.